The Claude API advisor tool, a beta feature, is a tool definition with type `advisor_20260301`, name `advisor` and a `model` field naming the more capable model to consult. It is appended to the tools list of the driver (the cheaper model doing the work) and enabled with the `advisor-tool-2026-03-01` beta. From then on the driver decides when to consult it. In this Python code from the Claude Cookbook cost optimization guide, `adjudicate` is the notebook's claims-agent function, `TOOLS` its tool list, and `OPUS` and `SONNET` its model constants.

```python
advisor = {"type": "advisor_20260301", "name": "advisor", "model": OPUS}

partial(
    adjudicate,
    model=SONNET,
    effort="low",
    cache=True,
    tools=TOOLS + [advisor],
    betas=["advisor-tool-2026-03-01"],
)
```